Priya, an engineer at a manufacturing firm, already has a federated training job that runs from start to finish in simulation. The results are mediocre, and she would like an agent's help improving them.

Her request fits `nvflare-autofl`, a skill in the NVIDIA FLARE plugin for Claude. Its description says to use it for agent-assisted Auto-FL optimization of an existing NVFLARE (NVIDIA FLARE) job in simulation, POC, or production. Because her job already exists and runs in one of those three settings, she meets the condition, and she can ask for Auto-FL optimization of that job.

The description also sets limits: "Do not use for code conversion, diagnosis-only work, or deployment setup." If Priya only had an unconverted training script, or only wanted to know why a job failed, the plugin's conversion skills or `nvflare-diagnose-job` would be the ones to consider. Deployment setup is outside `nvflare-autofl` as well.